`role` on a hillclimb `Turn` accepts exactly five values. `Turn` is one entry of an eval transcript in the state schema (v2) used by the Claude API skill's report tooling, and it has this shape:

```ts
{
  role: "system" | "user" | "assistant" | "tool_call" | "tool_result",
  content:  string,
  name?:    string,
  thinking?: string,
  attachments?: Attachment[],
}
```

The fields `name`, `thinking` and `attachments` are optional, while `role` and `content` carry no `?` marker.